**`SKILL.md` that cannot be read: effect on `reach`**

`SKILL.md`, the file belonging to each skill in a plugin, affects `reach` in the Claude Enterprise Plugins API when it cannot be read. An unreadable command file has the same effect. The outcome depends on the version's other declarations:

- With an MCP server or a CLI, `reach` is `remote`.
- Without one, `reach` is `null` (unclassified) or `privileged`.

Under today's rules, such a version is never `contained`.